Jonas standardized his company's monitoring on gRPC. After he configured the desktop app the same way and pointed it at his gRPC receiver, data from developers' coding sessions flows in, but nothing from the application itself ever appears.

Claude Desktop on third-party (3P) applies `otlpProtocol`, the key that selects the transport for its OpenTelemetry export, per session type. Code sessions export over the protocol as configured, including `grpc`, which is why Jonas sees them. The desktop application's own event stream, exported under the `service.name` value `claude-desktop`, always uses `http/json`, whatever `otlpProtocol` is set to.

The endpoint doesn't change with the protocol, so that stream can't reach an OTLP/gRPC receiver. To collect both streams in one collector, Jonas sets `otlpProtocol` to `http/protobuf` and `otlpEndpoint` to the collector's OTLP/HTTP receiver, conventionally on port 4318.